Claude Code was in early testing at L'Oréal with 30 to 50 developers, according to the Claude case study on the company. The case study reported that this testing was showing promising results for engineering productivity. Claude Code is one of the tools, alongside GitHub Copilot, through which L'Oréal uses Claude across its software development lifecycle.